**For convenience I mount my whole home directory into my self-hosted Claude Managed Agents sandbox. The agent only needs one repo, so does it matter?**

It matters, because tools in a self-hosted sandbox run with whatever permissions your process has. What the task needs doesn't narrow that: if the process user can read or change a mounted file, a tool execution can as well.

Two steps shrink the blast radius, meaning the damage that one bad tool execution can do. Mount only the directories your tools require, which in your case is the single repository. Then apply least privilege to the user that the process runs as.

Anthropic's security boundary in Managed Agents (beta) stops at the sandbox, so these limits are yours to set.